# Troubleshooting: Revoke API Key calls in the Claude API

This entry covers `POST /v1/organizations/api_keys/{api_key_id}/revoke`, the beta organization endpoint of the Claude API that permanently turns off an API key.

**The revoke call came back with a 5xx status. Is the key off?**
Possibly not. After a 5xx error from this endpoint, the API key might still work. Send the revoke request again.

**The revoke call came back with a 403. How do I tell which failure it was?**
The status alone can't tell you, because both of the endpoint's specific error codes use HTTP 403:

| Error code | HTTP status |
|---|---|
| `api_key_requester_unconfirmed` | 403 |
| `sandbox_egress_restricted` | 403 |

Read the response body. The code is the value at `error.details.error_code`, so a handler has to go down through `error` and then `details` to reach it.

**I got an error that carries neither of those codes.**
The two codes above aren't the complete list of possible failures. Any method in the Claude API can also return the general HTTP errors, and Revoke API Key is no exception. Error handling should include a branch for failures outside the two named codes.

**An application's requests started being refused after someone revoked a key.**
If the application uses the revoked key, this is the expected result. Once a key is revoked, its `status` is `archived` and requests made with it are refused. Revocation can't be undone, so the old key won't come back, and the application needs a different, working key.